**I'm trimming our Claude policy down to the bare minimum. Can the human review line go?**

No. Claude Academy's tutorial for nonprofits says every version of an AI use policy needs it, however short the document gets. The example wording is a single sentence:

> A staff member reviews anything AI produces before it is sent externally, published, or used to make a decision about a person.

That sentence names three triggers for review: sending something outside the organization, publishing it, and relying on it in a decision about someone. A donor appeal drafted in Claude falls under the first, for instance. "A person checks the output" is the fourth of the six decisions that make up the tutorial's one-page policy.